A real-estate listings team retired an old pricing server and wants Claude to stop reaching it. Their habit is to pass Helm only the changed settings along with `--reuse-values`. After such an upgrade of their Claude Platform MCP tunnel (research preview), the deleted route is still there, and no error appeared.

Helm's deep-merge behavior can silently fail to remove deleted routes when `--reuse-values` is used. For the Anthropic MCP tunnel chart, the right practice is to maintain a complete `values.yaml` and pass it each time. The team removes the old key from `gateway.config.routes` in that full file and upgrades without the flag:

```bash
helm upgrade mcp-tunnel \
  oci://us-docker.pkg.dev/anthropic-public-registry/charts/mcp-tunnel \
  --version 2.1.0 \
  -n mcp-tunnel \
  -f values.yaml
```